A ferry operator's booking team is writing its launch checklist for a planner in which several AI helpers check sailings, cabins and vehicle space. The release manager asks two things: whether the multi-helper feature is still in beta, and whether switching cloud providers would change the answer.

The planner uses session threads in Claude Managed Agents, where each agent of a multiagent session works in its own thread. The feature is in beta, and requests need this beta header:

```
managed-agents-2026-04-01
```

Switching providers would not change the status. Managed Agents is beta on all four platforms that offer it: the Claude API, Amazon Bedrock, Claude Platform on AWS, and Claude Models on Google Cloud (Anthropic managed). The checklist should record the feature as beta and list the header as a requirement, whichever of the four the team picks.